**The `programs` object**

`programs` is an object in the example response of Get User Profile, a beta endpoint of the Claude API. It has two entries there. The `cyber` entry holds `requirements`, `status` and `tiers`, and the tiers `a`, `b` and `c` each have a `status` of their own. The `efs` entry is null.

```json
"programs": {
  "cyber": {
    "requirements": null,
    "status": "active",
    "tiers": {
      "a": {
        "status": "inactive"
      },
      "b": {
        "status": "inactive"
      },
      "c": {
        "status": "inactive"
      }
    }
  },
  "efs": null
}
```